**Three refusals on an EFS bucket and their causes**

These entries apply to a customer-held Amazon S3 bucket built with the Terraform setup file for Enterprise Frontier Safeguards (EFS) on Claude Platform.

**Your own IAM role is refused every S3 action on the bucket.**
Look at the role's name. This condition belongs to the deny statement `OnlyThisStacksAnthropicRoles`:

```hcl
Condition = {
  ArnLike    = { "aws:PrincipalArn" = "arn:${local.partition}:iam::*:role/anthropic-efs-*" }
  ArnNotLike = { "aws:PrincipalArn" = "arn:${local.partition}:iam::${local.account_id}:role/anthropic-efs-${local.role_digest}-*" }
}
```

A role named `anthropic-efs-*` passes only if it lives in the bucket's AWS account, has no path, and carries this bucket's 20-character `role_digest` followed by a hyphen. A second statement, `NoAnthropicRoleUnderAPath`, rejects any `anthropic-efs-*` role placed under a path. Use a role without `anthropic-efs-` in its name or path rather than editing the policy.

**Permanently deleting a version under `slab/` fails.**
This is intended. `NobodyHardDeletesSlabVersions` denies `s3:DeleteObjectVersion` to principal `*` for `slab/` and `safeguards-data/slab/`, so no caller is exempt. Lifecycle rules are unaffected and still remove versions. If the aim is to empty the bucket, that statement must be removed before anything else.

**"Test setup" or a later check fails after someone tidied the lifecycle configuration.**
"Test setup" is the Claude Console's check of the bucket. It, or a later check, fails a bucket that lacks one of the required lifecycle rules or has gained an expiry rule. Compare the bucket's rules with those in the file the Console gave you; they have to match what was written. Review retention is changed through the `review_expiry_days` variable, not through a new rule.